**Connector suggestions in Claude**

Connector suggestions are offered by Claude when a request needs an app or service, whether or not the user has connected it. A connector is an MCP server that links Claude to such an app. The user doesn't need to name the connector, unless it's for shopping. Asking Claude to find a trail to hike this weekend, for example, can bring up a connector for a trail-finding app. In chat on Team and Enterprise plans, Claude suggests connectors only from those the organization has added.